**I spend my whole day in a terminal, and a teammate mentioned the LogRocket plugin for Claude Code. What would I actually use it for, and would I still need to keep switching windows?**

According to its marketplace listing, the LogRocket plugin for Claude Code supports four kinds of work, "all without leaving your terminal." You can investigate bugs that users report by searching and watching session replays. You can analyze patterns in how features are used. After a deployment, you can identify regressions. The plugin can also surface high-impact issues. For those four jobs, then, the listing's claim is that you stay in the terminal the whole time.